**Conversation content on the Claude API**

Conversation content means the prompts that a customer sends and the outputs that Claude returns. On the Claude API, Anthropic does not retain this content by default. One exception exists, for the models that Anthropic designates as Covered Models. Those require 30-day retention, unless the organization qualifies to use them with zero data retention.